A tidy-minded engineer at a warehouse-inventory startup, whose AWS KMS key serves a forecasting workspace and a reorder-assistant workspace, has put the organization ID and both workspace identifiers under a single `StringEquals` block in the draft key policy.

The workspace-limited `AllowAnthropicCMEKCrypto` statement for Anthropic customer-managed encryption keys (CMEK) uses two different operators. The organization ID is matched with `StringEquals` on `kms:EncryptionContext:anthropic:org_uuid`. Compartment IDs, which identify the workspaces, are matched with `StringEqualsIfExists` on `kms:EncryptionContext:anthropic:compartment_uuid`. Both keys take an array:

```json
"Condition": {
  "StringEquals": {
    "kms:EncryptionContext:anthropic:org_uuid": ["<ORGANIZATION_UUID>"]
  },
  "StringEqualsIfExists": {
    "kms:EncryptionContext:anthropic:compartment_uuid": [
      "<FORECASTING_COMPARTMENT_UUID>",
      "<REORDER_COMPARTMENT_UUID>"
    ]
  }
}
```

The compartment array lists every workspace that uses the key, here both of them, because an unlisted workspace can't use it. If the key already protects data, the policy needs one more statement beyond this one.